**Alpha of 0.05 two-sided or 0.025 one-sided**

Two alpha (significance) levels are on offer for a trial's primary endpoint: 0.05 for two-sided testing and 0.025 for one-sided. Superiority trials typically test two-sided, with an alternative hypothesis that intervention and control differ. Non-inferiority trials typically test one-sided, and their alternative is that the intervention is non-inferior to control. The null hypothesis is typically worded as no difference between the groups. Claude writes these elements into protocol Section 9.1 when following the clinical-trial-protocol skill from Anthropic's anthropics/life-sciences repository.